A developer building a homework-help app on the Claude API wants to stop paying full price for tool definitions that are identical on every request. A colleague warns that storing them for reuse costs extra upfront, so the developer asks how much traffic it takes to come out ahead.

With prompt caching on Claude Platform, the upfront cost is the cache write, the step that stores content for reuse. Cache writes carry a 25 percent markup over base input pricing. That markup pays back on the second request that hits the cache.

For an app that sends stable tool definitions across many student sessions, the break-even point arrives quickly. A reasonable starting point for a high-volume agent is therefore to enable prompt caching on tool definitions from the start, then add other context-management approaches as needs appear.